**A blank "model" column in an agent table**

Tomás maintains an admin screen for a TypeScript Agent SDK application. One table shows each helper agent and the model it runs on. Some cells are empty, others say `inherit`, and he was about to treat both as the same thing.

They mean different things. The table is built from `AgentInfo`, the SDK type that describes a subagent available through the Agent tool, and its `model` field is optional. It holds an alias or a model ID when the agent names a model. The value `'inherit'` means the subagent uses its parent's model. When `model` is `undefined`, Claude Code picks the model in the subagent model order, so the cell should say so instead of copying in the parent's model.

```typescript
function modelLabel(agent: AgentInfo): string {
  if (agent.model === undefined) return "Picked by Claude Code";
  if (agent.model === "inherit") return "Parent's model";
  return agent.model; // alias or model ID
}
```